`VITE_API_URL` is the environment variable that supplies the API base URL to Canopy's frontend at build time, according to the API contract in the Canopy build plan in Anthropic's archived `riv2025-long-horizon-coding-agent-demo` repository. The same contract states that all endpoints return JSON and that errors use standard HTTP status codes. For cross-origin resource sharing (CORS), it allows the CloudFront domain as the origin.